# Encoding thinking-block compatibility as a lookup (Python)

A router on the Claude API can warn before a model switch discards reasoning. A thinking block is used only if the answering model reads blocks from the model that produced it; otherwise the API drops it for that request as `model_binding_mismatch` and the request still succeeds. The rules hold on every platform offering both models.

```python
HAIKU_5_5_READERS = {
    "Opus 5.5", "Sonnet 5.5", "Opus 5.6",
    "Sonnet 5.6", "Fable 5.2", "Mythos 5.2",
}

BASE = {"Opus 5.5", "Sonnet 5.5", "Haiku 5.5", "Opus 5"}
FAMILY = {"Fable 5.2", "Mythos 5.2", "Fable 5.1",
          "Mythos 5.1", "Fable 5", "Mythos 5"}

READS = {  # plus earlier Opus, Sonnet and Haiku models
    "Sonnet 5.6": BASE,
    "Opus 5.6": BASE | {"Sonnet 5.6", "Fable 5.2", "Mythos 5.2"},
    "Fable 5.2": BASE | FAMILY,
    "Mythos 5.2": BASE | FAMILY,
}
```

The keys are display labels, not API model IDs, and each model also reads its own blocks.

`HAIKU_5_5_READERS` is a closed set. Exactly these six other models use Claude Haiku 5.5's thinking, so a target outside the set means lost reasoning for that call.

The two 5.6 rows show the gap between them. Claude Sonnet 5.6 stops at the shared base, while Claude Opus 5.6 adds Claude Sonnet 5.6, Claude Fable 5.2 and Claude Mythos 5.2. These 5.6 rules have not yet been observed directly.

The rows for Claude Fable 5.2 and Claude Mythos 5.2 are identical: each reads the other, the four earlier Fable and Mythos models, and the base. Moving onto either from those producers keeps the reasoning.

Extend the sets with any earlier Opus, Sonnet or Haiku models that your router uses.